**Going back to an earlier point in a unified Claude conversation**

A person partway through a conversation with Claude might want to start a new path from an earlier point. When chat and Claude Cowork run together in a single conversation, as they do in the unified Claude experience, that option, called branching, isn't offered. Claude can still be stopped or redirected while it works. This limit affects Pro, Max, and Ultra accounts with the unified experience, along with Team and Enterprise organizations where **Chat and Cowork unified** is on.